# Choosing how far Claude Tag goes on a bug

Claude Tag is Claude working in a team channel as @Claude. With the repository connected, it can handle bugs at several levels of involvement, and the person asking decides which one.

| What you need | What to ask for | What Claude Tag does |
|---|---|---|
| An explanation of the bug, with the code left alone | The cause only | Posts its findings in the thread, changes no code and opens no pull request |
| A proposed fix for one report | Reproduce and fix, as a reply to the report | Reproduces the bug, finds the cause and opens a draft pull request |
| CI updates on an existing pull request | Follow the pull request | Posts each CI result in the thread |
| A first attempt on every incoming report | One standing instruction | Tries to reproduce each new report, then posts a draft pull request or what it tried |

**Diagnosis or fix.** Pick the diagnosis when you want the cause but intend to decide on the change yourself. Pick the full fix when you want a draft pull request to review.

**Following a pull request.** The pull request does not have to be Claude's; it can follow one whoever opened it. If you want to be notified only about problems, ask Claude to tag you only when a check fails.

**Acting on every report.** This option is called standing work, and it depends on a setting: Respond automatically must be on for the channel. You send the instruction one time, and from then on Claude can act on new bug reports without anyone tagging it. A draft pull request is not guaranteed for each report, since Claude may instead post an account of what it tried.